**Two agents, same number of tool calls, but only one loses its prompt cache. Why?**

*Both use the Claude API. One issues its calls in parallel, the other one after another.*

The difference is how positions are counted. A `cache_control` breakpoint looks back no more than 20 positions for a prior cache entry. On the Claude API, consecutive `tool_use` blocks collapse into one position, and consecutive `tool_result` blocks collapse into one as well. Your parallel agent's batch of calls and its batch of results therefore use two positions, which leaves the previous request's entry inside the window. The sequential agent alternates calls and results, so its positions pile up. A long enough loop adds more than 20 of them, and the next request silently misses.